**Reporting a tool error to Claude: choose one field**

An application on the Claude Messages API has two equivalent ways to say that a tool call ended with an error, and each `tool_result` block may use only one. The block can set `is_error: true`, or it can set `status: "failed"`. Either way, it needs non-empty text in `content`. Code that adds `is_error: false` to every result by default has to drop it from any block with a `status`, including the `"running"` blocks of async tools. This combination is not allowed:

```json
{ "type": "tool_result", "tool_use_id": "toolu_01", "status": "running", "is_error": false, "content": "Still running." }
```